# Troubleshooting file and folder imports in Claude Desktop on 3P

These entries cover the **Import from Claude** wizard in Claude Desktop on third-party (3P), when you supply a claude.ai export file or a folder of sessions yourself.

**The Export data page is missing on claude.ai.**
The export lives at **Settings > Privacy > Export data**, where you click **Export**. When **Export data** isn't shown, ask a workspace owner to enable member data export. That setting is off by default on Team and Enterprise workspaces, and it can't be turned on in a HIPAA-ready organization. Personal accounts can always export.

**The download link in the email no longer works.**
claude.ai sends the link by email once the export is ready, and the link expires after 24 hours. Download the file within that window.

**The export arrived as several `.zip` files.**
Download every one of them. In the wizard, click **Choose file…** and select them all together. For an export that is a single `.zip`, select just that file.

**The file option is turned off.**
Your administrator may have set `allowedOrganizationUuids` under `claudeAiImport`. With that list in place, you can import only by signing in to claude.ai, from a listed organization, and the options for files and for earlier local sessions are disabled.

**A folder on a network drive won't import on Windows.**
Step 2 of the wizard lets you add a folder that holds sessions, such as a backup or a folder copied from another machine. On Windows, that folder has to sit on a local disk. Network shares and mapped network drives can't be imported from, so copy the folder onto the computer and add the local copy.